Always flush streamed output: that rule applies to TypeScript programs that print Claude API responses while they are being generated. Flushing puts each piece of text on the display right away, so someone running a script sees the answer grow as it arrives. In code that uses the Anthropic TypeScript SDK, the recommended call for this is `process.stdout.write()`, shown here in a listener for the stream's `text` event, which passes each delta string:

```typescript
stream.on("text", (chunk) => process.stdout.write(chunk));
```